**Reading whiteboards through Zoom Whiteboard MCP**

Finding and opening existing Zoom whiteboards is the job of the read workflow in the Whiteboard MCP guide of the partner-built Zoom plugin for Claude, found in Anthropic's knowledge-work-plugins repository. That workflow covers two tools of the Zoom Whiteboard MCP server. To see which boards the current user or admin context can access, the tool is `list_whiteboards`. To fetch one board when its `whiteboard_id` is known, the tool is `get_a_whiteboard`.